**Q: I'm new to administering this. What makes Claude Desktop on 3P ask people to log in with Microsoft when it's connected to Foundry, and when do they see it?**

Users get a **Sign in with Microsoft** page the first time they launch the app, provided two conditions hold. The Entra ID tenant and client IDs (`inferenceFoundryTenantId` and `inferenceFoundryClientId`) must be set, and `inferenceCredentialKind` must be `interactive`. When a user clicks the button, Claude Desktop starts a sign-in against `login.microsoftonline.com`. The experience from that point is decided by `inferenceFoundryAuthFlow`: a verification code to enter in the browser (device code, the default), a browser sign-in with no code (`browser`), or the operating system's native account picker (`broker`).